# Voice mode and dictation in the Claude apps, compared

The Claude apps offer two features for people who want to speak rather than type. Anthropic described both in November 2025, under the heading "Think out loud." They differ in purpose and in the devices that support them.

| | Voice mode | Dictation |
|---|---|---|
| What it is | Natural conversations with Claude | A way to talk instead of type |
| Where it is available | Mobile | Mobile and desktop |
| Uses Anthropic names | Brainstorming, quick questions, working through problems | Times when the user would rather talk than type |

Voice mode is the conversational feature. Anthropic connected it to the moment when an idea has to be talked through before it is ready to write down, and presented it as a mobile feature.

Dictation covers more devices. Someone at a desktop computer who would rather speak can use it, and so can someone on a phone. Of the two features, it is the one that Anthropic listed for desktop.

Mobile is where the two overlap, and Anthropic named further things that Claude can do there. On mobile, Claude can draft messages, create calendar invites, or make plans using the user's location. A mobile user therefore has both ways of speaking to Claude as well as these three practical tasks.